By default, a Claude Agent SDK agent does not carry the schema of each MCP tool or each non-core built-in tool in its context from the start. Those definitions are deferred and loaded on demand, and the feature responsible is tool search. Core built-in tools, Read, Edit and Bash among them, are treated differently and have their definitions included with all requests. The deferral is not guaranteed, since some tool search configuration cases cause all schemas to be loaded upfront instead.